**Q: Our sessions sometimes can't execute code at all. I'd guess Claude for Manufacturing skills still give a count but flag that it was done by hand. Correct?**

Correct. The `shared/computed-figures.md` file in Anthropic's Claude for Manufacturing plugin tells skills in sessions without code execution to say **"counted by reading, not computed — verify before relying on it,"** both on the figures block (the table listing each reported figure) and beside any figure that matters. A hand count must never be presented as a computed one. The file describes this as `absent-is-not-zero.md`, another of the plugin's files, applied to the method rather than the data. Its reasoning is that an unverified number named as unverified is useful, while one dressed as computed is worse than none.